Aiko runs a tabletop game assistant whose system prompt holds a thick rulebook. She hesitates to store each new chat message for reuse, fearing that every turn would save the entire rulebook all over again.

Prompt caching in the Claude API does not work that way. A cache breakpoint is a content block carrying `"cache_control": {"type": "ephemeral"}`. When that breakpoint moves to the latest user message on each turn, only the newly added conversation content is written to the cache, not the whole prompt.

The Claude Cookbook's multi-turn example (August 14, 2024, `claude-sonnet-4-5`) wrote 187,360 tokens on turn 1, with a whole novel in the system prompt. Turns 2, 3 and 4 wrote just 36, 258 and 305 tokens.

Aiko keeps one marker on the rulebook's system block, places another on only the newest user message, and watches `cache_creation_input_tokens` in each response's `usage` to confirm the small writes.